Setting `SELF_HOSTED_AGENT_PROXY_ACCEPT_INLINE_SECRETS` to `false` makes Claude Code's self-hosted Agent Proxy tell Anthropic about the setting. Anthropic then refuses each request through that proxy that needs any of these:

* A secret saved in your organization's settings
* A header value that a rule in a bundle adds
* A token for an OAuth sign-in
* A token made from a saved private key or service account key

The variable goes in the proxy's environment, and without it the proxy accepts such values by default.